Ahead of a contract renewal, a workspace administrator at a retail chain starts a spreadsheet of 300 employees, noting who has chat-only access to Claude and who also has the coding tool. She plans to decide person by person which seat each one should get next year.

That sorting isn't needed. Her Claude Enterprise plan uses the legacy Chat and Chat + Claude Code seats, and such a plan transitions automatically to the single Enterprise seat model at its next contract renewal. When that happens, all users move to the Enterprise seat, whichever seat type they hold now. The Enterprise seat includes Claude Code, Cowork, Chat and more, so former Chat users and former Chat + Claude Code users end up with the same seat. Questions about the renewal go to her Anthropic Contact or the Sales team.